**Approving the same kind of edit twenty times**

An open-source maintainer asks Claude Desktop to update many files in her GitHub repository. She works outside Auto, and she used to approve each write separately.

For third-party (3P) deployments, Claude Desktop v19.28495.1 (2026-12-15) added "Allow for this task" to approval cards, the prompts in which Claude asks before it uses a tool. The option appears for write tools of the built-in GitHub and Microsoft 365 connectors, in tasks and chats outside Auto. She chooses it when the card for the file-writing tool appears.

There are exceptions. Tools that send messages or change events still ask every time. To have Claude always ask for another tool, that tool is set to `ask` in `toolPolicy`.